# Questions and answers for a first-time Claude Code mod author

**What exactly am I building?**
A mod is a Claude Code plugin. Its JavaScript or TypeScript code registers event handlers, which are called hooks, and Claude Code runs a hook when the matching event happens. Claude calling a tool is one such event, and the spinner being drawn is another.

**How many files does a small mod take?**
Three. The manifest is `.claude-plugin/plugin.json`. The file `hooks/hooks.json` points to your code file. The code itself goes in `hooks/register.js`, known as the hooks module, which tells Claude Code the events on which to run your functions.

**Do I have to enable mods first?**
No, they're on by default. You do need a recent enough version.

**Which version is that?**
It depends on where you work. For the terminal, use Claude Code v2.1.287 or later, and check with:

```bash
claude --version
```

The Claude Desktop app carries a separate copy of Claude Code, and mods work in it from v2.1.286. To see that copy's version, start a local session in the Code tab, enter `/status`, and look at the **Claude Code** row, which shows a value such as `2.1.286`.

**How do I switch off just one installed mod?**
Run `/plugin`, go to the **Installed** tab, and disable or uninstall that mod's plugin.

**Can I get one session without any of the mods I installed?**
Yes. Launch Claude Code with `--safe-mode`. Your other customizations are disabled in that session as well.